**Reference: the tools of the ClickFunnels connector for Claude**

The ClickFunnels connector, which links Claude to a ClickFunnels account, exposes eleven tools. In alphabetical order they are:

- `create`
- `current_workspace`
- `describe_category`
- `destroy`
- `fetch`
- `list`
- `list_workspaces`
- `read_action`
- `switch_workspace`
- `take_action`
- `update`

None of these names refers to a particular kind of ClickFunnels data. There is no tool named after contacts, orders or courses, even though the connector's marketplace listing says that it works across every major area of ClickFunnels, including funnels, contacts, courses, emails, store, forms, blogs, sites and workflows. Three of the names contain the word "workspace" (`current_workspace`, `list_workspaces` and `switch_workspace`), two contain "action" (`read_action` and `take_action`), and one contains "category" (`describe_category`).

Categories are central to how the connector operates. It follows a discovery-based design, in which Claude starts by exploring what a category makes available and afterwards reads, creates or updates records for the user.

Writing follows one rule across the whole connector. Every write action goes through the ClickFunnels V2 API and is carried out with the permissions of the user who connected the account.